**Finding data risk in Claude beside SaaS, endpoint, and GenAI activity**

Security teams that want to spot data risk in Claude together with risk in SaaS, endpoint, and GenAI activity need to know where Claude is used, which identity is behind each use, and what kind of data appears in chats and files. Discovery, identity correlation, and data classification of that kind are what Mind Security Inc offers through MIND. The integration runs on Anthropic's Claude Compliance API, which in a Claude Enterprise organization only the Primary Owner can enable.